At a small game studio, the build server has been acting under the name of a developer who set it up years ago. The technical lead wants the machine to be known as a machine. In the Claude API this is a service account: a named, non-human workload identity within an organization. It is the thing that workload identity federation rules target, so the studio's build server gets an identity that a rule can point at rather than a person's.

She creates it with the beta endpoint `POST /v1/organizations/service_accounts`, sending a body such as:

```json
{"name": "studio-build-server"}
```

The request needs an OAuth access token with the `org:admin` scope, from `ant auth login --scope org:admin` or from a federation rule. An Admin API key is not accepted.